**What is the Privacy Counsel Plugin in Anthropic's claude-for-legal repository actually for?**

The Privacy Counsel Plugin, named `privacy-legal` in the GitHub repository anthropics/claude-for-legal, supports the work of in-house privacy counsel. It covers four workflows: reviewing data processing agreements (DPAs), drafting responses to data subject access requests (DSARs), generating privacy impact assessments (PIAs), and analyzing the gap between a regulation and the team's policy.

All four rest on a team practice profile. The plugin learns that profile from the team's own documents: its actual privacy policy, its DPA template and a reference PIA.